**What GitHub counts toward a one-approval branch rule**

A GitHub branch rule asking for a single approval doesn't ensure that a person gave it. In repositories using Claude Approvals, the approving review that Claude posts can be the one approval GitHub counts. The tally leaves other things out. A comment reading `@claude approve` isn't an approval in GitHub's eyes, and neither is a policy seat, an approval slot defined in the Approvals policy file, when the pull request's author fills it.